**There's a thread in my session's list that I never delegated, and it's already terminated. What is it, and did it use one of my thread slots?**

Check its `agent` value. If it has the form `{"type": "advisor", "model": ...}`, the thread is an advisor consultation, and `model` holds the advisor model that you configured. Its `parent_thread_id` points to the session's primary thread.

In Claude Managed Agents (beta), an advisor is a model that the primary thread consults mid-turn for guidance. The platform spawns a thread for each consultation, and the thread terminates itself on completion, which matches what you saw.

It took no slot, because advisor threads are exempt from the limit of 25 child threads. Advisor models aren't available on Amazon Bedrock.